Kwame is building a shipping assistant for a logistics firm. His parcel-tracking server describes its actions and their parameters, and he has been retyping those descriptions by hand so Claude can see them.

Because the server speaks the Model Context Protocol (MCP), a TypeScript client can fetch the descriptions with `listTools()` and reshape them. The MCP client tutorial for TypeScript (TypeScript MCP SDK 2.0.0 or higher, with `@anthropic-ai/sdk`) maps every MCP tool into an Anthropic tool definition. `name` and `description` carry over unchanged, while the parameter schema is renamed: MCP calls it `inputSchema`, and the Anthropic Messages API calls it `input_schema`.

```typescript
const toolsResult = await this.mcp.listTools();
this.tools = toolsResult.tools.map((tool) => ({
  name: tool.name,
  description: tool.description,
  input_schema: tool.inputSchema,
}));
```

Here `this.mcp` is the SDK's `Client` and `this.tools` is an `Anthropic.Tool[]`. Kwame passes it as `tools` when calling `messages.create` with `claude-haiku-5-5`.